`ant messages create` makes a Messages API call from the terminal, provided the `ant` CLI for the Claude API is already installed and authenticated. The example passes three flags, `--model`, `--max-tokens` and `--message`:

```bash
ant messages create \
  --model claude-opus-5-6 \
  --max-tokens 1024 \
  --message '{role: user, content: "Hello, Claude"}'
```

The `--message` value here carries the role `user` and the content text.